Wei upgraded the SDK behind his Model Context Protocol (MCP) server after seeing that it supports an optional capability he wanted. He deployed, tested, and nothing behaved differently. Since the capability was marked Stable, he had assumed it would simply be on.

MCP extensions are always disabled by default and require explicit opt-in from the developer. The rule holds at every stage: Experimental, Beta and Stable. A Stable extension such as MCP Apps is therefore just as inactive out of the box as an Experimental draft.

Wei has to enable the extension deliberately. Clients and servers advertise their support in the `extensions` field of their capability declarations. With protocol version `2026-07-28` and later, a server does this in its `server/discover` response:

```json
"capabilities": {
  "tools": {},
  "extensions": {
    "io.modelcontextprotocol/ui": {}
  }
}
```